**Claude Code SDK to Claude Agent SDK for Python: version 0.1.0**

The Claude Code SDK covered versions before 0.1.0, and upgrading from it to the Claude Agent SDK for Python brought both breaking changes and new features at version 0.1.0. `ClaudeCodeOptions` was renamed to `ClaudeAgentOptions`. System prompt configuration was merged, and settings control became explicit. Programmatic subagents and session forking were added as new features. Code written after the rename imports the options class like this:

```python
from claude_agent_sdk import ClaudeAgentOptions
```